**Writing a starter template that every team will copy for Claude Managed Agents. What should the `tools` block contain before anyone knows their job's needs?**

Ship the recommended baseline: the prebuilt toolset `agent_toolset_20260401`, `auto` as its permission policy, and both web tools off.

```json
{
  "tools": [
    {
      "type": "agent_toolset_20260401",
      "default_config": { "enabled": true, "permission_policy": { "type": "auto" } },
      "configs": [
        { "name": "web_fetch", "enabled": false },
        { "name": "web_search", "enabled": false }
      ]
    }
  ]
}
```

`default_config` applies to all tools, and `configs` overrides individual ones. Teams get shell, file and local search tools immediately. A team whose job needs the web changes `enabled` to `true` on the one entry it requires, `web_search` for finding pages or `web_fetch` for reading a URL. Keep both entries in the template, because a toolset with only a `type` turns the web tools on.